**I keep one agent definition in a JSON file and want a different name per run. If both the file and a flag set `name`, which does `ant` use?**

The flag wins. The `ant` CLI takes a full request body as a JSON or YAML document on stdin, merges its fields with your flags, and gives flags precedence:

```bash
ant beta:agents create --name "Staging Agent" < body.json
```

Everything else in the document is sent as written, including nested fields that have no matching flag, so the file can hold the complete definition. One caution applies: `@` file references inside the document, such as `@./notes.txt`, are expanded and the named files are sent, so use only documents whose source you trust. Agents are in beta, hence the `beta:` prefix.